# Troubleshooting: Claude's Wolfram Alpha tool result starts with "Error:"

**Applies to:** the Python code in the Claude Cookbook recipe on using the Wolfram Alpha LLM API as a tool with Claude (April 3, 2024).

**Symptom.** The script raises no exception, but the tool result is a string that begins with `Error:` and a status code.

**Cause.** The string comes from `wolfram_alpha_query`, the function that calls Wolfram Alpha:

```python
def wolfram_alpha_query(query):
    encoded_query = urllib.parse.quote(query)
    url = (
        f"https://www.wolframalpha.com/api/v1/llm-api?input={encoded_query}&appid={WOLFRAM_APP_ID}"
    )
    response = requests.get(url, timeout=30)
    if response.status_code == 200:
        return response.text
    else:
        return f"Error: {response.status_code}: {response.text}"
```

Status 200 returns the response body. Any other status returns the error string instead of raising.

**Where the string goes.** It reaches Claude like any other tool result. The recipe's second request holds three messages: the original prompt, Claude's first reply (`message`), and a user message with a `tool_result` block tied to the tool call (`tool_use`) by its id.

```python
response = client.messages.create(
    model=MODEL_NAME,
    max_tokens=2000,
    tools=tools,
    messages=[
        {"role": "user", "content": prompt},
        {"role": "assistant", "content": message.content},
        {
            "role": "user",
            "content": [
                {
                    "type": "tool_result",
                    "tool_use_id": tool_use.id,
                    "content": str(tool_result),
                }
            ],
        },
    ],
)
```

**What to check.**

1. Read the status code and the response text inside the error string.
2. Confirm that `WOLFRAM_APP_ID` no longer equals the placeholder `"YOUR_APP_ID"`. The request sends this value as `appid`, and it must be a real AppID. You can create one for free after signing up with Wolfram Alpha.
3. If you changed the function, confirm that the query still passes through `urllib.parse.quote` before it fills the `input` parameter.